YAML files became a way to version Claude API resources on April 8, 2026, when Anthropic shipped a command-line client that supported this. Someone who also works in Claude Code gained native integration from the same client, and the launch further promised faster interaction with the API. The tool that offered all three is the `ant` CLI.